An Enterprise member who holds the built-in **Admin** role may look for **On-call** in the claude.ai **Code** sidebar and not find it. Channel managers are in the same position, and neither group can open setup for Claude Tag on-call, Claude's Slack incident-response feature. On the Enterprise plan, running setup at `claude.ai/oncall` takes one of two things: being an Owner, or having a custom role with **Claude Tag Admin** set to **Can manage**. A member with that custom role setting is called a Claude Tag admin.